The skill-development skill in the plugin-dev plugin contrasts good and bad descriptions for SKILL.md frontmatter, using a hooks skill for Claude Code. Its good example is in third person and lists trigger phrases:

```yaml
description: This skill should be used when the user asks to "create a hook", "add a PreToolUse hook", "validate tool use", "implement prompt-based hooks", or mentions hook events (PreToolUse, PostToolUse, Stop).
```

Three bad examples follow, each with its fault. "Use this skill when working with hooks." is in the wrong person and vague. "Load when user needs hook help." is not third person. "Provides hook guidance." has no trigger phrases.